**Rejected session creation: rate limit or validation?**

A run of a Managed Agents deployment (beta on the Claude API) may fail because its request to create a session was rejected. When validation is the cause, the failure is non-retryable and the run's `error.type` reads `session_creation_rejected_error`. When the cause is rate limiting, the cron schedule continues to fire and later runs have a chance of succeeding, though success is not guaranteed; that case is labeled `session_rate_limited_error`. Both appear in records from `GET /v1/deployment_runs`.